After a run finishes, a research software engineer compares the project folder with the paths named in the prompts. One is missing: there is no SECTION.md anywhere under topics/. She starts to suspect that a step crashed partway.

The absence is expected in the Clinical Trial Forecast skill, the Claude Science skill in the anthropics/life-sciences repository that estimates a registered trial's probability of success. This file is not written in the skill's runs:

```
topics/<section>/SECTION.md
```

It is one of the places where a prompt's file layout differs from the run's. The skill's integrator prompt allows for the gap in its own wording, saying that the file "may not exist". The engineer has no failed step to infer from the missing file, and a helper agent following the integrator prompt has already been told that it may not be there.